**Design note: one table for skill activities from the Compliance API**

We store skill events from `GET /v1/compliance/activities` in a single table. This note explains which columns each activity type can fill.

| Activity type | `skill_id`, `skill_name` | `scope`, `owner_user_id` | Meaning of `skill_version` |
|---|---|---|---|
| `claude_skill_created` | yes | yes | version that was created |
| `claude_skill_deleted` | yes | yes | latest version at deletion |
| `claude_skill_replaced` | yes | yes | version after replacement |
| `claude_skill_security_scan_completed` | yes | no | version that was scanned |
| `claude_skill_enabled` | yes | no | field not defined |
| `claude_skill_disabled` | yes | no | field not defined |

**Every column here allows null.** A "yes" means that the type defines the field. `skill_id`, `skill_name`, `scope`, `owner_user_id` and `skill_version` are all optional and nullable where they exist.

**Version is always read together with type.** Because `skill_version` describes a different moment for each event, reports label it by activity type and never treat it as a generic current version.

**Scope keeps its three values.** The field distinguishes a member's own skill from the organization's, using `"personal"`, `"organization"` or `"unspecified"`. We store the string unchanged.

**Enable and disable rows describe one account.** `claude_skill_enabled` and `claude_skill_disabled` record a user turning a skill on or off for their own account. They define no scope, owner or version, so a report that needs the owner looks it up from a created, replaced or deleted row with the same `skill_id`, when one is available.

**Known gap.** A skill that works as a plugin is recorded under `claude_plugin_*` activity types instead of these six, so this table does not include it.